"The rules written beforehand" and "combinations by configurations" are the two additions that a measured Claude API latency search makes to the standard latency report. The first comes with the budget that was approved and the amount spent. The second gives what the first pass dropped, the number it was dropped on, and what was left out. Combinations are sets of changes switched on together, and configurations are mixes of model, effort and thinking.